**Q: Why would I touch Cloud Run's invoker IAM check when deploying Claude Gateway with Terraform, and what's the recommended way?**

Claude Gateway runs its own OIDC, so the Cloud Run invoker IAM check must be either opened or disabled. The Terraform example in the anthropics/claude-code repository (`examples/gateway/gcp/terraform/`) offers two variables for this in `terraform.tfvars`: `invoker_iam_disabled` and `allow_unauthenticated`. The preferred choice is to disable the check:

```hcl
invoker_iam_disabled = true
```

This setting creates no `allUsers` binding, and it works under Domain Restricted Sharing, where organizations reject `allUsers`. The other variable, `allow_unauthenticated = true`, is only the fallback, because it opens the check by granting `allUsers` `run.invoker`.